At a media agency, every client has its own Slack channel, and the account director cares less about which employee asked Claude for help than about which channel the cost came from. His developer already pulls spend per person and wonders whether another tool is needed.

The same endpoint handles it. The beta cost endpoint of the Analytics API, `GET /v1/organizations/analytics/cost`, can group spend for Claude Tag (Claude working in Slack) by more than `claude_tag_user_id`. It also supports `slack_channel_id` and `claude_tag_category`. For the director's view, the developer changes the grouping in the query:

```
group_by[]=slack_channel_id
```

The other requirements stay in place: a Claude Enterprise plan, an API key with the `read:analytics` scope, and the `anthropic-beta: analytics-usage-cost-2026-08-24` header on every request.